**Labeling reference images by their order in a Claude prompt**

Claude recognized the Italian Melton Officer pants in a photo after receiving three product images ahead of it and one sentence naming them by position. Image order ties the labels to the pictures: references go first in a single Messages API `user` message, the photo to identify goes last, and the text block lists the names "(in order)" before asking about the last image. This is the object-identification pattern from the Claude Cookbook's May 8, 2024 vision notebook, whose code uses `claude-opus-5-5`. Each `*_b64` variable in this Python code is a base64-encoded PNG.

```python
from anthropic import Anthropic

client = Anthropic()

content = [
    {"type": "image", "source": {"type": "base64", "media_type": "image/png", "data": data}}
    for data in [wrinkle_b64, officer_b64, chinos_b64, target_b64]
]
content.append({
    "type": "text",
    "text": "These pants are (in order) WRINKLE-RESISTANT DRESS PANT, ITALIAN MELTON OFFICER PANT, SLIM RAPID MOVEMENT CHINO. What pant is shown in the last image?",
})

response = client.messages.create(
    model="claude-opus-5-5",
    max_tokens=2048,
    messages=[{"role": "user", "content": content}],
)
```